The developer of a security-testing product has heard about Claude Mythos 5.2 and wants to know how the company could get it, and whether the budget and design worked out for Claude Fable 5.2 would need redoing.

Claude Mythos 5.2 offers the same capabilities as Claude Fable 5.2 and shares its specifications and pricing. Plans built on Claude Fable 5.2's figures carry over, including the 1M-token context window, the 128K max output, and the price of $8 input and $40 output per million tokens.

Access is what differs. Claude Mythos 5.2 is available only to organizations verified through Anthropic's verification programs, such as the Cyber Verification Program, described at https://support.claude.com/en/articles/14604842. An organization requests access in one of two ways: it applies to the program that covers its use case, or it contacts its account team.